The 20-block lookback window is a limit in Claude prompt caching, the Claude API feature that reuses an already processed prompt prefix. A breakpoint is a content block marked with `cache_control`. From each breakpoint, the API walks backward through the prompt looking for a cache entry written by an earlier request, and it checks at most 20 positions. An entry lying further back than that is not found, and the request misses the cache silently, with no error to signal it.